A logistics planner is testing a skill that builds delivery schedules as CSV files. One check asks whether every row has a date, and she expects to revise the skill and rerun the tests several times. Reading each file by eye would get tedious.

For checks like this, the skill-creator skill in Anthropic's claude-plugins-official repository gives Claude a rule for the grading step: when an assertion (a pass/fail check on a run's output) can be checked programmatically, write and run a script rather than eyeballing it. The skill gives three reasons. Scripts are faster, they are more reliable, and they can be reused across iterations.

Reuse fits the planner's case, since results are organized as `iteration-1/`, `iteration-2/` and so on, and the same script can check each round. Grading results are saved to `grading.json` in each run directory.